**Users see an empty chat window while our agent works. Did our integration break?**

*We moved to Claude Fable 5.2, and the logs show plenty of tool activity but hardly any messages.*

That pattern matches a known behavior of Claude Fable 5.2, one that appears with no change to your code. The model can go through long runs of tool calls while producing little user-facing text. It might also make its very first tool call without saying what it's about to do, so a turn can open with no visible explanation. If your product depends on running commentary to keep people informed during long turns, check this behavior when you carry prompts over from an earlier model.